Claude for M365 in Excel on the web faces two size limits. One request is limited to 5 MB, which means large reads and writes can fail on the web. Separately, a workbook opened in a browser can be up to 100 MB, with the exact ceiling depending on your subscription. Open files larger than that in Excel on the desktop.